**Q: The Claude Office add-in's redirect addresses go under the "Web" platform in my Entra app, since one of them is an https URL, correct?**

A: No. When you register your own Entra app for the Claude Office add-in, both redirect URIs belong under the **Single-page application** (SPA) platform, not Web and not Mobile/desktop. The claude-for-msft-365-install plugin's steps are *Authentication*, then *Add a platform*, then *Single-page application*, where you add both of these:

```
brk-multihub://pivot.claude.ai
https://pivot.claude.ai/msal-redirect.html
```

If either URI is missing or was added under the wrong platform, the result is the redirect URI mismatch error `AADSTS50011`.